Tobias volunteers as treasurer for a community garden. He attached the plot-assignment spreadsheet to a Claude chat, asked for help rebalancing the waiting list, and then sent the committee a link so they could follow the reasoning. One member replied that she could read the discussion but couldn't find the spreadsheet anywhere.

Nothing went wrong. Tobias used a public link, which lets anyone who has it view a snapshot of a Claude chat on Free, Pro, Max, and Ultra plans. Files attached to the chat are not part of that snapshot. The committee can read the conversation, but the attached spreadsheet doesn't travel with it.

To let members check the rows themselves, Tobias has to send them the spreadsheet separately, alongside the link.